A game studio uses an agent to port levels between engines, a job that builds up many working files. The developer avoids setting a spending limit because he fears that hitting it would kill the job and throw the files away, so he watches costs by hand.

Session budgets in Claude Managed Agents (beta, header `managed-agents-2026-04-01`) do not destroy anything. A budget is a hard ceiling on spend at public list rates, set at session creation. On reaching it, the session is not terminated. It pauses and goes idle with a `stop_reason` of `budget_reached`, and both its history and its sandbox are preserved just as for any other idle session.

He can pass a `budget` when creating the porting session and watch for `budget_reached`. If the job deserves more spend, changing or removing the budget resumes the work that it paused.